A Skill that works by itself can still degrade the other Skills that Claude has loaded, so an enterprise should evaluate it in both settings. Running it alone is evaluation in isolation, and running it next to the existing Skills is coexistence testing. Production approval should wait until results confirm accurate triggering, good output, and no regressions in the active set. In the Agent Skills lifecycle, this work is the test step.